**Surprise renewals on the card statement**

Kofi runs a two-person studio and discovers forgotten software subscriptions only when the charges appear. The billing notices were in his inbox all along, and he wants them gathered with running totals.

The Subscription Manager example for the TypeScript email agent demo in `anthropics/claude-agent-sdk-demos` fits this goal. It is described in the UI State and Components Specification, a design spec rather than a record of shipped features. Its persistent data, called UI state, has the ID `subscription_manager` and this initial value:

```typescript
{ subscriptions: [], totalMonthly: 0, totalYearly: 0 }
```

The listener `billing-email-listener.ts`, a script that reacts to email, detects billing emails. Three actions edit the data: `add-subscription.ts` adds a subscription manually, `update-subscription-cost.ts` updates its cost, and `unsubscribe.ts` marks a subscription as cancelled. Kofi could view the result as a billing timeline, a cost breakdown by category or a sortable list.